# `Sandbox prompt closed` in Claude Code

`Sandbox prompt closed` is a Claude Code runtime message tied to an action that was blocked. Its fix is a single request: ask Claude to try the blocked action again. That recovery step applies in the CLI, the Desktop app and cloud sessions, because all three wrap the same Claude Code CLI.